Which entries in the model dropdown need extra AWS preparation? A product manager at an online-store catalog writer asks this before release. The tool generates product descriptions for merchants through Amazon Bedrock, and many merchants have no storage arrangement of their own for retained requests.

Those merchants are end customers without Enterprise Frontier Safeguards (EFS), Anthropic's feature for keeping retained prompts and responses in storage the customer controls. For them, the models to flag are Claude Fable models and Claude Opus 5.6. Before serving these, the platform sets its account's retention mode to `aws_review` in each Region it uses:

```bash
aws bedrock put-account-data-retention --mode aws_review --region us-east-1
```

If the catalog tool sends traffic to more than one Region, the release checklist needs one such call per Region. When a non-EFS merchant's requests are retained, Amazon stores and reviews them.